**Q:** Which LaTeX packages and environments does the math-olympiad skill's output template load?

**A:** The template in presentation_prompts.md (math-olympiad plugin, Anthropic's claude-plugins-official repository) has a minimal preamble, described as "Aletheia's environments, none of its ornament." It uses no `tcolorbox` and no custom colors. It is an 11pt article with 1.25in margins, and it defines theorem, lemma, claim, proposition, definition and unnumbered remark environments:

```latex
\documentclass[11pt]{article}
\usepackage[margin=1.25in]{geometry}
\usepackage{amsmath, amssymb, amsthm, mathtools}
\usepackage[shortlabels]{enumitem}
\usepackage{hyperref}

\theoremstyle{plain}
\newtheorem{theorem}{Theorem}
\newtheorem{lemma}{Lemma}
\newtheorem{claim}{Claim}
\newtheorem{proposition}[theorem]{Proposition}

\theoremstyle{definition}
\newtheorem{definition}[theorem]{Definition}
\newtheorem*{remark}{Remark}
```

Propositions and definitions share the theorem counter, and the starred `\newtheorem*` leaves remarks unnumbered.